# Briefing: The Design of the Zoom Plugin's `ZoomWebSocketClient`

**What it is.** The partner-built Zoom plugin in Anthropic's knowledge-work-plugins GitHub repository has a websockets skill, and its connection management reference offers `ZoomWebSocketClient` as a complete example. The class is written in JavaScript on the `ws` and `axios` packages.

**Inputs.** Its configuration has four values. `accountId` comes from `ZOOM_ACCOUNT_ID`, `clientId` from `ZOOM_CLIENT_ID`, `clientSecret` from `ZOOM_CLIENT_SECRET` and `subscriptionId` from `ZOOM_SUBSCRIPTION_ID`.

**Event delivery.** Application code subscribes with `client.on(eventName, handler)`, which adds the function to a `Map`. When a message comes in, the client parses it as JSON, uses `event.event` as the lookup key and calls the matching function with `event.payload`. Messages without a registered handler are dropped.

**Keep-alive.** An interval of 30000 ms sends `ws.ping()`, provided that `readyState` equals `WebSocket.OPEN`. The interval is stopped when the socket closes and also by `disconnect()`:

```javascript
disconnect() {
  this.stopPing();
  this.ws?.close(1000);
}
```

**Close codes.** A close code reports why a WebSocket connection ended. The reference describes five common ones. Code 1000 is a normal closure and a clean shutdown. Code 1001, "going away", means the server is shutting down, and 1006, an abnormal closure, indicates a network issue; both call for reconnecting. Code 1008 is a policy violation that calls for checking token validity. Code 1011 is an internal server error, to be retried later.

**Recovery.** The class reconnects on every code except 1000. Its delay in milliseconds is `Math.min(1000 * Math.pow(2, this.reconnectAttempts), 30000)`, which yields waits of 1, 2, 4, 8 and 16 seconds and then holds at the 30-second cap. When the client closes the socket on purpose, in `disconnect()` or in `refreshToken()` (the method that renews the access token), it uses `close(1000)`, so the automatic reconnect does not run.